**Capping one classifier run below $10 in Claude Approvals**

Ten US dollars of estimated spend is the point at which Claude Approvals (public beta, Team and Enterprise plans) stops a custom classifier run when nothing else is set. That figure is not a guarantee on the bill, which can come out above the cap. To stop a run earlier, for instance at $5, set a whole-dollar amount in the classifier's `def.yml` with `budget`:

```yaml
# .claude/classifiers/change_risk/def.yml
budget: { cost: 5 }
```

Below $5, a run on a large pull request can stop before it answers.